**How to Assemble the Single HTML Artifact for algorithmic-art**

The algorithmic-art skill in Anthropic's anthropics/skills repository has Claude deliver two things: an Algorithmic Philosophy in markdown or text that explains the generative aesthetic, and one self-contained HTML artifact of interactive generative art. These steps cover the artifact.

1. Begin from `templates/viewer.html`. The skill rules out writing the page from scratch.
2. Load p5.js version 1.7.0 from cdnjs. That CDN script is the only import the skill permits.
3. Keep all styling in an inline `<style>` block.
4. Provide a `canvas-container` div for the drawing and a `controls` div for the parameter controls.
5. Place every piece of p5.js code in an inline `<script>`: parameter objects, classes, functions, `setup()`, `draw()` and the UI handlers.

The skill shows this outline:

```html
<!DOCTYPE html>
<html>
<head>
  <!-- p5.js from CDN - always available -->
  <script src="https://cdnjs.cloudflare.com/ajax/libs/p5.js/1.7.0/p5.min.js"></script>
  <style>
    /* All styling inline - clean, minimal */
    /* Canvas on top, controls below */
  </style>
</head>
<body>
  <div id="canvas-container"></div>
  <div id="controls">
    <!-- All parameter controls -->
  </div>
  <script>
    // ALL p5.js code inline here
    // Parameter objects, classes, functions
    // setup() and draw()
    // UI handlers
    // Everything self-contained
  </script>
</body>
</html>
```

The finished file holds the p5.js reference, the algorithm, the parameter controls and the UI together. It is meant to work immediately in claude.ai artifacts or in any browser, with no setup. For that reason the skill marks one rule as critical: there are no external files, and everything apart from the p5.js CDN link is embedded inline.